Waiting until the context window is nearly full is too late when a Claude API conversation continues during summarization. The history gets no shorter at the moment the summary is requested. It lengthens with each new turn and shrinks only after the returned block has been put in place of the older messages. An application therefore sends the request early enough to fit those in-between turns. That headroom is a requirement of background compaction, which is in beta.